Hoping to silence a nightly alert, the administrator of a laundromat chain's loyalty app marked a wrongly configured security setting as done. The vendor page turned green, but the developer's alert fired again.

The alert reads the Claude Compliance API's Security posture results (`GET /v1/compliance/organizations/{organization_id}/security_posture`), and it is behaving as designed. On an automatic control whose check fails, `rating` remains `failed` unless an accepted risk is in effect. The sign-off, called an attestation, affects such a control like this:

- No attestation: `status` is `failed` or `review`.
- Failed: `status` is whatever the automatic check gives.
- Completed: `status` is `failed`, even where the check gives `review`.
- Accepted risk: `status` is `failed_check_accepted_risk`, rated `passed`.

The administrator chose Completed. With that attestation in effect, the Security posture page shows Passed while the response says `failed` and returns `attestation` as `null`, so the entry does not display the sign-off.